**Reading the JWT that an EKS cluster signs for Anthropic**

Take a service account named `inference-worker` in the `inference` namespace of an EKS cluster. The JWT that its pod presents for Workload Identity Federation with the Claude API has the subject `system:serviceaccount:inference:inference-worker`. The cluster's OIDC issuer signs it and is named in `iss`. Its `aud` is `https://api.anthropic.com`, set by the `serviceAccountToken` projection. A `kubernetes.io` claim lists the namespace plus the service account's name and uid, and `exp`, `iat` and `jti` are present too. This JWT is the EKS projected service-account token.